**Retrospective: lowering the cost of a transcript-scoring pipeline on the Claude API**

*What happened.* Our pipeline scores podcast transcripts against a long rubric that is identical in every request. We were spending credits faster than planned, and Tomás kept returning to the Claude Console's Billing page, `platform.claude.com/spending/billing`, to buy more.

*The wrong assumption.* We already used prompt caching, the feature that lowers the cost of repeated context such as our rubric. When someone proposed the Batch API, which suits work that is not time-sensitive, we debated which of the two discounts to keep. The debate was unnecessary. On the Claude API the Batch API discount and the prompt caching discount stack, so adopting one never required giving up the other.

*The decision.* Nobody needs the scores immediately, so we moved the job to the Batch API and left caching in place. Running both features together costs significantly less than standard API calls. We will estimate the amount from our model's own rates, because cache read prices vary from model to model.

*A limit to remember.* If this job ever moves to Claude Managed Agents, the Batch API discount will not follow it. Those sessions are stateful and interactive, and they have no batch mode.

*Follow-ups.*

- Tomás will update the team's card. Payment methods are managed on the same Billing page where credits are purchased.
- Mei will collect our remaining pricing questions and email them to support@anthropic.com, the address for additional questions about Claude API pricing.